**My MCP server still runs on HTTP+SSE. What should I move to, and when does the old transport go away?**

Move to Streamable HTTP. SEP-2596 (created 2026-04-17), the Model Context Protocol's feature lifecycle and deprecation policy, classified the HTTP+SSE transport as Deprecated and named Streamable HTTP as its migration target. It set the earliest removal at three months after the SEP reached Final.

That point marks eligibility only. HTTP+SSE is not dropped automatically when the grace period ends, since removal is a decision that the Core Maintainers take during release preparation. SEP-2596 is preserved as a record of the design as accepted, so check the current MCP specification and its changelog for the transport's present status.